The ToolUniverse integration for Claude, a desktop extension in the Claude Desktop App with 600+ vetted scientific tools, has several uses for pharmaceutical and biotech companies. They can streamline drug development pipelines, enhance target identification, improve compound design and optimization, and run virtual drug screening. They can also accelerate report generation and target assessment, de-risking and validation.